An interactive application built on the Claude Agent SDK needs a way to surface approval prompts for the agent's tool calls. The setup for this has two parts: a tool approval callback, `canUseTool`, and the `"default"` permission mode (`permissionMode` in TypeScript, `permission_mode` in Python). Calls that require approval and that no allow rule covers are routed to the callback. Leaving the callback out does not let those calls through, because the result in that case is denial.